**Can I skip HSM for my Claude CMEK key? Also, does it matter where I put the key?**

You can skip it, but Anthropic strongly recommends HSM protection for a Google Cloud KMS key used with customer-managed encryption keys (CMEK). In the gcloud CLI, the `--protection-level=hsm` flag on `gcloud kms keys create` selects HSM. Leaving that flag out gives you a key with software protection.

As for placement, any Cloud KMS location is allowed. The choice affects latency: `us-east5` and `us-central1` give the lowest. A key in either of those locations with HSM protection follows both pieces of guidance.